**Glossary: terms used in Claude's preserved thinking**

**Thinking block.** The part of an assistant turn that holds Claude's reasoning. Claude can draw on it in a later turn when the application returns it with the conversation.

**Preserved thinking.** The Claude Platform feature that settles which returned thinking blocks a model can use. Its status is stable.

**Supported models.** `claude-fable-5-2`, `claude-mythos-5-2`, `claude-fable-5-1`, `claude-mythos-5-1`, `claude-opus-5-6`, `claude-opus-5-5`, `claude-sonnet-5-6`, `claude-sonnet-5-5` and `claude-haiku-5-5`.

**Supported platforms.** The Claude API, Amazon Bedrock (including bedrock-runtime), Claude Platform on AWS, Claude Models on Google Cloud in its Anthropic managed and Google managed forms, and Microsoft Foundry. The feature is stable on each.

**Prefix check.** A test that what came before a thinking block is unchanged. A block is tied to `system`, to `tools` and to every earlier message. If any of these differs, the block fails, and the request can receive a 400 error.

**`The block is bound to a different conversation`.** The error text that signals a preserved thinking failure. Look for a change to the system prompt, the tools or a message that comes before the thinking block.

**`prefix_mismatch_behavior`.** The setting that chooses what happens to a request that fails the prefix check. One outcome is a 400 error. The other is that the API drops the blocks that failed, which has a cost.

**`input_transformations`.** A part of the response listing the thinking blocks that the API dropped or let through.